**Q: I'm new to all this. Why would an open source protocol like MCP need an antitrust policy at all?**

The policy's stated purpose is to avoid antitrust risks while the project does its work. The Model Context Protocol (MCP) Antitrust Policy describes the goal of the open source project as developing a universal standard for model-to-world interactions. That includes enabling LLMs (large language models) and agents to connect with external data sources and tools and to make use of them. The policy calls this mission pro-competitive. Still, meetings among actual or potential competitors carry a risk of improper disclosure or anti-competitive conduct, so the MCP project adopted the policy to steer clear of those risks as it develops the standard.